**First time trying self-hosted Claude Managed Agents with Docker Compose. I asked the agent to run `hostname`; it answered me, but the bash call just hangs. Which log do I read?**

Read the workers' log:

```bash
docker compose logs sandbox
```

Workers are the part of the Compose stack that run each session in its own sandbox container. An agent that replies while its tool call never finishes indicates that no worker is polling the environment. One cause the log can reveal is a worker exiting because it couldn't reach the Docker daemon's socket. If the workers turn out to be running, check instead whether all 10 of them are taken by other sessions.